An argument-level `description` in a Claude API tool's `input_schema` (the JSON schema of the function's arguments) explains one argument in detail. It is written in addition to the overall tool description, and best practice is to provide one for every argument. In Python, the `date_format` argument of a `get_current_datetime` tool is documented like this:

```python
"date_format": {
    "type": "string",
    "description": "A string specifying the format of the returned datetime. Uses Python's strftime format codes.",
    "default": "%Y-%m-%d %H:%M:%S"
}
```